Choosing a model is a decision that Tourplan would otherwise have to train every user on, and the Claude Enterprise model router removes it, according to the company's Head of Platform. In his view, staff end up with the right model for the job and don't need to think about the choice. The comment on the router, known as Auto, came from Dan Powell.